Lucia maintains a Bash script that vets tool calls for a biology research group, and she doesn't want to rewrite it for the three members on Windows. Their machines lack Git, and an earlier attempt to add `"shell": "powershell"` didn't help.

Her script runs as a hook, at a set point in a Claude Desktop on 3P session. A Bash hook can stay as it is once each Windows device is prepared:

1. Install Git for Windows in its default location, `C:\Program Files\Git`.
2. Remove `"shell": "powershell"` from the hook if it's set.
3. Quit and reopen Claude Desktop.

One default deserves a decision. A hook that fails or times out lets the tool call go ahead. Lucia wants a broken check to stop the call, so she adds this to the hook:

```json
"onFailure": "block"
```